The **Test users** list, which names who can link to a Linked billing app (Claude Platform OAuth, beta) before it is live, is edited in the Claude Console:

1. Open the app from the OAuth apps page at https://platform.claude.com/customers/oauth-apps.
2. On the **Settings** tab, find the list under **Who can link**.
3. Enter the email address of a person's Claude account and click **Add**, repeating for each person.
4. Click **Save changes**.